# How to route Claude Code's default models through `global.` profiles on Amazon Bedrock

Follow these steps when your Amazon Bedrock account has `global.` inference profiles enabled, but Claude Code would derive a geography-specific prefix such as `us.` from your AWS region. They concern the Amazon Bedrock Invoke API, where Claude Code resolves its built-in default models to cross-region inference profile IDs.

**1. Confirm that `global.` profiles are enabled.** If Claude Code can't list the inference profiles in your account, it applies the prefix without checking, and requests come back with a 400 error when no profiles with that prefix are enabled.

**2. Set the variable.** In Bash or Zsh:

```bash
export ANTHROPIC_BEDROCK_REGION_PREFIX=global
```

In PowerShell:

```powershell
$env:ANTHROPIC_BEDROCK_REGION_PREFIX = "global"
```

In a `us-*` region, the primary model changes from `us.anthropic.claude-opus-5-6` to `global.anthropic.claude-opus-5-6`.

**3. Check the spelling.** Only `us`, `eu`, `apac`, `jp`, `au` and `global` are valid. Claude Code ignores anything else and uses the prefix derived from your region.

**4. Know where the variable has no effect.**

- In AWS GovCloud regions, Claude Code uses `us-gov.` regardless, since that is the only prefix that routes within the GovCloud partition.
- Inference profile IDs and ARNs that you configured yourself are left as you wrote them.
- Values in the `modelOverrides` setting, which maps model versions to your own profiles, aren't rewritten either.

A model named by its Anthropic-format ID is handled differently: it goes through the same mapping as the `/model` picker.

The variable names the prefix that Claude Code tries first, so treat `global` as a preference. It doesn't guarantee that every request uses a `global.` profile.